**Why a session's files are missing from your own sandbox**

A developer who expects an agent to find a dataset or a GitHub repository already in its working directory will find neither when the session runs in a self-hosted sandbox and nothing staged them. In the Claude Managed Agents beta, Anthropic performs no file or repository mounts for self-hosted sandboxes. Putting session-specific content in place is the job of the code you run, such as the spawn script that launches a sandbox for each session.